How long can a single reply be, and how much context is available? For requests to Claude Fable 5.2 (`claude-fable-5-2`) or Claude Mythos 5.2 (`claude-mythos-5-2`), the output ceiling is 128k tokens for each request. The context window is 1M tokens by default. The two models don't differ from each other on either figure.